A startup's web app already lets customers log in to their accounting provider with OAuth. Mei, the front-end lead, wants an agent built on the TypeScript Claude Agent SDK to use the provider's MCP (Model Context Protocol) server with that login.

The SDK doesn't open a browser or run an interactive OAuth flow, so Mei's application completes the flow and passes the access token in the server's `headers`:

```typescript
// Implement getAccessTokenFromOAuthFlow for your OAuth provider.
const accessToken = await getAccessTokenFromOAuthFlow();

const options = {
  mcpServers: {
    "oauth-api": {
      type: "http",
      url: "https://api.example.com/mcp",
      headers: {
        Authorization: `Bearer ${accessToken}`
      }
    }
  },
  allowedTools: ["mcp__oauth-api__*"]
};
```

`getAccessTokenFromOAuthFlow` is a function Mei implements for her provider, and the URL is a placeholder for the real server. The wildcard in `allowedTools` permits all tools from the server named `oauth-api`.